**One name, three meanings: `Anthropic::MessageParam` at runtime, in Sorbet, and in RBS**

Version 2 of the Claude Ruby SDK, which uses API version `2026-10-21`, keeps the constant `Anthropic::MessageParam` but gives each role a class: `UserMessageParam`, `AssistantMessageParam`, and `SystemMessageParam`. What the constant is good for depends on where it appears.

**At runtime it works as a factory.** Calling `.new` on it yields an object of the class selected by `role:`.

```ruby
hash = { role: :user, content: "Hello, Claude" }

Anthropic::MessageParam.new(**hash)
Anthropic::UserMessageParam.new(content: "Hello, Claude")
```

Both lines produce a `UserMessageParam`. The double splat is necessary because the factory accepts keywords only. An `ArgumentError` follows when `role:` is missing or falls outside the three roles. The second line has no `role:`, as the class already implies it.

**In Sorbet it is the wrong type for instances.** A signature that names `Anthropic::MessageParam` does not accept the objects built above. The type for the three classes is `Anthropic::MessageParam::Variants`, and beta code uses `BetaMessageParam::Variants`. The former `MessageParam::OrHash` has been removed, and an `OrHash` is available on each role class individually.

**In RBS it hides the fields.** A value declared as `Anthropic::MessageParam` has no `role` and no `content`. The SDK's alias `Anthropic::Models::message_param` is the one to declare, or `Anthropic::Models::Beta::beta_message_param` for beta messages. Before v2 that alias stood for the hash form of a message. It now stands for the union of the role classes, so an unchanged signature that mentions it describes something different after the upgrade.